The `supplier-quote-request` skill in the Claude for Manufacturing plugin names two metrics: buyer hours per sourcing event, and time from sourcing trigger to RFQ issued. The latter is the second segment of the escape-to-RFQ metric for Chain 5, the plugin's path from a supplier-caused escape to an alternate source. The skill records `rfq_issued_at` in its own sourcing record when the buyer says the package went out, not on the inbound supplier-caused flag. It does not claim to improve requalification lead time: "Samples, first article and PPAP take what they take."